Mei is estimating how fast a Zoom integration for a law firm can send requests, and a partner has asked whether the firm's subscription tier changes the answer. According to the meeting-automation guide in the Zoom plugin for Claude, it does. The guide gives per-second limits that depend on two things: whether a call falls in the Light or the Heavy category, and whether the account is on the Pro plan or on Business+.

| Call type | Pro | Business+ |
|---|---|---|
| Light | 30/sec | 80/sec |
| Heavy | 10/sec | 40/sec |

On Pro, Mei plans for at most 30 Light calls and 10 Heavy calls each second. A Business+ account raises those ceilings to 80 and 40 per second. The guide points to https://developers.zoom.us/docs/api/rest/rate-limits/ as Zoom's reference on rate limits.